**When server policy displaces a runner image's policy file**

Once server-managed settings deliver any policy key, a Claude Code cloud session in a self-hosted environment by default stops using the policy file baked into its runner image, except for the keys that Claude Code reads from every admin source. With no policy key arriving from the server, the session applies the runner's managed settings file. Getting both to apply together requires an opt-in, which is the `"merge"` value of the `managedSourcesBehavior` key.